A drive-through ordering agent needs to keep the line moving. Its developer has confirmed that the provider serves the agent's model in fast mode, yet the self-hosted Claude Managed Agents server, set to `bedrock`, won't save the agent with `speed` set to `"fast"`.

Fast mode is off by default with `bedrock`, and with a model gateway in any format other than `anthropic-messages`. To turn it on, set `fast_supported` to `true` in that model's entry in the server settings. Do so only where the provider serves fast mode for the model; otherwise the agent saves and its turns can fail.

The setting doesn't carry over to other clouds. Fast mode isn't available with `vertex`. With `foundry`, fast mode is a separate model, and putting `fast_supported` on the standard `claude-opus-5-5` model makes every turn fail for agents that request fast mode.